**Disabling `subagents.inline_agents` and `workflows`**

`subagents.inline_agents` and `workflows` are two settings of a `multiagent_20261001` block in Claude Managed Agents (beta). They control orchestrator-defined agents and server-run workflow programs, and both are on by default. Setting both to `{"type": "disabled"}` keeps every delegated task on the worker you listed. With either left on, the orchestrator could hand work to other agents, and the split between the expensive and the cheap model is no longer guaranteed. In Python, with `worker` as the listed agent:

```python
multiagent={
    "type": "multiagent_20261001",
    "subagents": {
        "type": "enabled",
        "inline_agents": {"type": "disabled"},
        "predefined_agents": [{"type": "agent", "id": worker.id}],
    },
    "workflows": {"type": "disabled"},
}
```